Chained onto `client.Messages.CreateStreaming(parameters)`, the `CollectAsync` method of the Claude API C# SDK takes a `MessageContentAggregator`, an object that gathers the stream's events. Collection happens in the same `await foreach` pass that handles those events, so no second pass, and thus no second request, is needed. After the loop has finished, `aggregator.Message()` returns the final `Message`.

```csharp
var aggregator = new MessageContentAggregator();
await foreach (RawMessageStreamEvent streamEvent in client.Messages.CreateStreaming(parameters).CollectAsync(aggregator))
{
    // inspect streamEvent here
}
Message message = aggregator.Message();
```